Shoppers use a used-car comparison assistant that streams a mix of thinking, server tool results and written advice. In one session a second model finished the reply, and the developer wonders how much of the earlier work it saw, since everything is still there in the message.

Presence in the message is misleading. With server-side fallback on the Claude API (beta header `server-side-fallback-2026-07-01`), a refusal in mid-stream hands the turn to a fallback model that continues only from the first model's `text` blocks. Every other block from before the handover remains in `content`, but the fallback model doesn't read it. Debugging should treat the earlier `text` as the only part of that output that carried over.

This account of what remains assumes the request doesn't enable Resumable Messages. With that feature on, different rules decide which blocks stay in `content`.